The wait during an agent's first run on Claude Managed Agents is filled with three tasks. A memory store gets seeded, but only if the design planned one. NEXT-DIRECTIONS, the version plan, gets a draft. The overview page `agent-overview.html` is updated by in-place edits that show a live status pill, object IDs as links to the Console and a new run-log row. These tasks make up the "while it runs" step of Anthropic's launch-your-agent Claude Code skill.